Readers of a local news site can tick a "check recent reports" box before asking its Claude-powered explainer bot a question. The developer notices that cache hits drop whenever someone flips the box mid-conversation.

The box turns the Claude API's web search tool on and off. Prompt caching reuses an unchanged request prefix, ordered `tools` → `system` → `messages`. Enabling or disabling web search invalidates the system and messages caches, so the bot's long editorial instructions and the chat history get reprocessed. The fix is to settle the web search setting when a conversation starts and hold it steady.

A flip can also produce an error. On models with preserved thinking, adding the web search tool invalidates the thinking blocks after that edit, and a request that sends those blocks back can get a 400 error. Changing tools by appending a message avoids it.